Renovation estimates take weeks of back-and-forth, so a contractor's quoting assistant on Claude Fable 5.1 needs shorter requests. Its developer plans to delete old messages in application code and refresh the price notes in the system prompt at the same moment.

Claude Fable 5.1 has preserved thinking, meaning the Claude API verifies each `thinking` block against the `system` prompt, `tools` and earlier messages that produced it. The check looks at the conversation as the client sent it, so the preferred ways to shorten are server-side: compaction or context editing (tool-result clearing, thinking clearing). The API's threshold compaction and context editing never count as edits.

The price refresh is another matter. After a threshold compaction block, the check on `messages` restarts, while `system` and `tools` stay checked. A compaction therefore gives no opening to rewrite the system prompt or alter the tool set.